Whether `--output` is mandatory depends on where the MCP tunnels setup component runs (Claude Platform, research preview). Inside a Kubernetes pod, `setup init` and `setup renew-cert` auto-detect the destination and default to `k8s-secret:mcp-tunnel`. Anywhere else the flag is required. It takes either a directory, written `dir:/path`, or a Kubernetes secret, written `k8s-secret:NAME`.

```bash
docker compose run --rm setup renew-cert --output=dir:/path
```